**Which cloud gives me the least choice of models for effort?**

Microsoft Foundry (hosted on Azure). Its list for effort, the parameter that controls how many tokens Claude spends on a response, has seven models, all through the Messages API:

- Claude Opus 5.5, Claude Opus 5 and Claude Opus 4.8
- Claude Sonnet 5.6, Claude Sonnet 5.5 and Claude Sonnet 5
- Claude Haiku 5.5

Two whole families are missing, since no Claude Fable or Claude Mythos model appears. Claude Opus 5.6, Claude Opus 4.7, Claude Opus 4.6, Claude Opus 4.5 and Claude Sonnet 4.6 are also left off. Don't confuse this with Microsoft Foundry (hosted on Anthropic), which is a separate hosting with an 18-model Messages API list.